**Design note: Claude Code instruction layout for the `shop` repository**

*Goal.* Give Claude Code shared, per-area, and personal instructions without one long file.

*Directory-level instructions.* We keep a `CLAUDE.md`, the markdown file of persistent instructions for Claude, at each level that needs one. For a developer who starts Claude Code in `shop/api/`, loading happens at two times:

| File | When it loads |
| - | - |
| `shop/CLAUDE.md` | At launch, first |
| `shop/api/CLAUDE.md` | At launch, second |
| `shop/api/CLAUDE.local.md` | At launch, third |
| `shop/api/tests/CLAUDE.md` | Once Claude reads, writes, or edits another file in `tests/` |

*Personal notes.* Individual preferences go in a gitignored `CLAUDE.local.md`. Within a directory, Claude Code appends that file after `CLAUDE.md`, so a developer's own notes are the last text Claude reads at that level.

*Topic rules.* As the project grows, we split instructions into markdown files in the project's `.claude/rules/` directory, which keeps them modular and easier for the team to maintain. Our conventions are:

- One topic per file.
- Descriptive names, such as `testing.md` or `api-design.md`.
- Subdirectories such as `frontend/` and `backend/` for grouping, which works because Claude Code discovers every `.md` file there recursively.

*Scoped rules.* Guidance that concerns only some files is scoped to specific file paths. Claude Code then brings the rule into context only when Claude works with matching files, which cuts noise and saves context space.